**Two ways to prompt for progress updates**

Progress updates are the short notes that supported models, such as Claude Opus 5.6 and Claude Mythos 5.2, write between tool calls. The feature is in beta on Claude Platform. When Claude writes few updates, developers have two ways to prompt for them. The first is to ask for updates in the system prompt. The second is to follow the pattern called "Reminding a quiet agent to send progress updates", which counts silent tool-calling steps and sends a turn-scoped system message asking Claude for an update.